**Q: Header fields on the claude-for-manufacturing intake form: which are required, which can be null?**

Six header fields are required: `contract_version`, `site` (which plant would build it), `customer`, `received_at`, `source_documents` and `field_sources`. The `source_documents` list covers every file in the RFQ (request for quote) package, with name, type and page count. The `field_sources` object maps field names to where their values came from.

Three fields are marked "Degrades" and may be null: `contact` (name, email and phone as given), `rfq_reference` (the customer's own reference) and `response_deadline`.

One field is optional: `supersedes_rfq`, a string or null, which is set when the RFQ revises an earlier one.